A film production company's script-coverage tool draws a pie chart of what each helper agent cost, and prints the sum of the slices as the job total. A producer notices that this total disagrees with the cost shown for the session in the Claude Console.

The mismatch is expected in Claude Managed Agents (beta). Each thread of a multiagent session reports its own `list_cost`, which is consumption priced at public list rates. Those per-thread figures are rounded independently, and they exclude the session's running-time cost, which is priced on the session's `active_seconds`. They therefore don't sum exactly to the session's `list_cost`.

The session figure is the authoritative one. The developer prints `list_cost` from the session's `usage` object as the job total, fetched after the session goes idle, and keeps the thread values only for comparing helpers with one another.